**Exempting some users from session deletion in Claude Desktop on 3P**

When certain people should be left out of an organization's session cleanup, give their configuration the maximum period of 3650 days for chats, tasks and Code sessions alike. All three periods need that value. The keys, which work in third-party mode only and start at version 1.52386.0, are `chatSessionRetentionDays` for chats, `taskSessionRetentionDays` for tasks (called `coworkSessionRetentionDays` before version 19.28495.0) and `codeSessionRetentionDays` for Code.